Telescope time is scarce, so an observatory's scheduling assistant on `claude-mythos-5-1` should get a second model's view before it commits to a night's plan. The developer tries `claude-opus-5-6` as that second model and also tries to make the consultation mandatory. Neither attempt works.

The Claude API advisor tool (beta, header `anthropic-beta: advisor-tool-2026-03-01`) is the right feature, with two limits. First, when the executor (the request's `model`) is `claude-mythos-5-1` or `claude-fable-5-1`, only four advisors are valid: `claude-mythos-5-2`, `claude-fable-5-2`, `claude-mythos-5-1` and `claude-fable-5-1`. Any other pairing returns `400 invalid_request_error`.

```json
{"type": "advisor_20260301", "name": "advisor", "model": "claude-mythos-5-2"}
```

Second, these two executors reject forced `tool_choice`, the setting that compels a tool call. The consultation has to be nudged from the prompt, for example: "Consult the advisor before finalizing the observing schedule."